**Q: I've been in-house a long time, and approvers who get pinged too often start skimming. Surely escalation-flagger holds back some borderline items to avoid that?**

It doesn't, and that is deliberate. The escalation-flagger skill in the commercial-legal plugin of Anthropic's claude-for-legal repository tells Claude: "Do not suppress an escalation because over-escalation might train approvers to skim." The skill classes skimming as an approver-experience problem and assigns the fix to the attorney, who adjusts the thresholds in the team's playbook. It rejects the alternative, in which the skill itself would make a subjective call on a contract term it is uncertain about.